Polling for results, as opposed to holding one connection open until Claude finishes, lowers exposure to network problems. Consider a service that submits lengthy generation jobs to the Claude API over a link of uncertain quality. If each job needs an unbroken connection, a drop can make it fail or time out with no response received. The Claude API feature that lets the service poll instead is the Message Batches API.